A user who opens a Claude Code on the web session in a sandboxed folder may notice that the branch was not switched to the session's branch. That is intended behavior from Claude Code 2.1.323 onward wherever Claude Code's sandbox is on, and a dialog gives the reason. The automatic switch was dropped for such folders in the Claude Code extension for VS Code.